Claude Opus 5 is available in five places, according to Anthropic: the Claude API, Claude Platform on AWS, Claude in Amazon Bedrock, Claude on Google Cloud, and Claude in Microsoft Foundry. Claude Platform on AWS and Claude in Amazon Bedrock appear as two separate entries in that list. The model's ID is `claude-opus-5`.